A cinema chain runs showtime-planning agents on Kubernetes and a small test stack on Docker Compose, both on self-hosted Claude Managed Agents 0.14.0. Neither setup ever had its networking configured by hand, and the upgrade changes the defaults on each.

On Kubernetes, `helm upgrade` requires `egress.mode` when you come from 0.14.0 or earlier. Set it in every sandbox values file. To keep the old default, use `publicInternet` together with `egress.clusterCIDRs` and `egress.cmaServer`.

On Docker Compose, releases after 0.14.0 have port 8400 listen only on `127.0.0.1`, so clients on other machines can't reach it directly. To serve those remote clients, such as the planners' workstations, put a TLS proxy on the Docker host.